**Side by side: what a create request can do that a continue request can't**

A message thread (Claude Messages API, beta header `message-threads-2026-08-12`) has two request types: create sends the full conversation, and continue sends only new messages.

| Topic | Create request | Continue request |
| --- | --- | --- |
| `cache_control` on `system` or `tools` | Set here, effective on all later turns | Counted again toward the limit of 4 |
| Breakpoint on a message block before the last | Keeps working on later turns | Stored ones don't count, and can't be moved or removed |
| Async tool result with `status: "running"` | Accepted wherever a request without `thread` accepts it | Can return `thread_not_found` |

A continue request can't send an earlier message again, so breakpoints stay put. On either type, a breakpoint on the last block of `messages` writes the cache on that request. Going over 4 breakpoints returns a 400 error, `thread_unsupported_request`.

New content can also end a thread. The first image in a conversation that had none, a `compaction` block with a summary, and, with async tools, a running `tool_result` or a later result for that call can each return `thread_not_found`.

The remedy is a fresh create request from your own copy, with `system` and `tools`, minus any response that stopped with `schema_enforcement_failed`. Include the async results. Remove breakpoints from earlier messages and, if you place them yourself, keep one on the last block. Then continue from the new `id`. A later async result can trigger the error again right after the replay, which doesn't always mean the API couldn't store the conversation.